The number of a Zoom Meeting SDK for Web error indicates its category. Codes 0-2 are general or success results, 3000-3999 concern meeting validation, and 4000-4999 report connection status. Higher up, 6000+ covers system and service errors, 10000+ the SDK version, and 13000+ Simulive. This grouping comes from an error-code reference inside the `meeting-sdk` skill of the Zoom plugin, a Claude plugin that helps plan, build and debug Zoom integrations. It lives in Anthropic's knowledge-work-plugins repository on GitHub under `partner-built/zoom-plugin`.